**Why an allowed Playwright click can still be blocked**

A Playwright click sent through an MCP (Model Context Protocol) server can be blocked in Claude Code although a rule allows it. Other browser actions and simulator actions from MCP servers are treated the same way. This behavior dates from Claude Code 2.1.340 (December 8, 2026), and it occurs when the action is flagged by the safety check that belongs to auto mode.